Enabling search, confining it to two sites and attaching a US location with the Los Angeles time zone all fit in a single JSON object in Claude Managed Agents. The sites go in an allow-list, the location goes in an object typed `"approximate"`, and the whole becomes the `web_search` item under `configs` in `agent_toolset_20260401`:

```json
{
  "type": "agent_toolset_20260401",
  "configs": [
    {
      "type": "web_search",
      "name": "web_search",
      "enabled": true,
      "allowed_domains": ["docs.example.com", "arxiv.org"],
      "user_location": { "type": "approximate", "country": "US", "timezone": "America/Los_Angeles" }
    }
  ]
}
```